`/code-review --comment` on a GitLab merge request makes Claude Code post the review's findings as a single note, using `glab`, GitLab's command-line tool. This requires Claude Code v2.1.257 or later. When `glab` isn't installed, Claude prints the findings in the terminal instead. To review merge request 123 and post the results:

```text
/code-review --comment !123
```